**Scripting the outbound federation switch instead of clicking through IAM**

*We set up AWS accounts with scripts. To let workloads reach the Claude API through Workload Identity Federation and STS tokens, there's an account setting to turn on. Is it console-only?*

No, you can script it. The setting is **Outbound web identity federation**, an account-level flag that is off by default, and the boto3 IAM client in Python can enable it:

```bash
python3 -c "import boto3; boto3.client('iam').enable_outbound_web_identity_federation()"
```

That one-liner does the same thing as enabling the option under **IAM > Account settings** in the AWS console. Until the flag is on, AWS STS `GetWebIdentityToken`, the call that issues the token for the Claude API, fails with `OutboundWebIdentityFederationDisabledException`.